A separate, second listener on the self-hosted Claude Managed Agents server exists solely to serve the egress gateway. Unless configured otherwise, it uses `:8410`, an address that covers all network interfaces. To move it to another address, change `egress.gateway_listen`, whose environment variable is `CMA_EGRESS__GATEWAY_LISTEN`. Do so only with `egress.gateway_enabled: true`, as the server refuses to start when an egress setting appears without it.